An Anthropic workspace's rate limits fall into six group types. Four are APIs: Message Batches (`batch`), Files (`files`), Skills (`skills`) and Token Count (`token_count`). One is the Messages API web search tool (`web_search`), and one is a family of models (`model_group`). The Terraform data source `anthropic_workspace_rate_limits` exposes each of these names as a read-only nested attribute under `items.group`.